A developer maintains a travel-booking assistant on the Claude API, and some requests lose the model's earlier reasoning. The response names the problem with a short word, but she cannot tell which line of her code causes it.

She has hit a preserved-thinking prefix break. When a `thinking` block is replayed, the API checks that the conversation before it is unchanged. The API's diagnosis header labels a failure with a `pattern` word, such as `system_rerendered` or `tool_set_changed`. The `prefix_diff.py` diff script uses the same words, so production diagnoses and local diffs line up.

The script adds two things. Attribution lines, such as `system[i] changed at char N`, locate the change between requests. The `--scan` option reports heuristic leads in the code, such as time and environment reads near prompt builders. She matches the word, reads the attribution line, and then follows the scan lead to the likely cause.